**Q: I assumed a bot built on the Zoom Meeting SDK would listen in the background where attendees can't see it. Is that how it works?**

A: No. According to the Meeting SDK Bot (Linux) guide in the Zoom plugin, a partner-built Claude plugin in anthropics/knowledge-work-plugins, a Meeting SDK bot joins as a real participant, and it appears in the meeting's participant list. Once it is in the meeting, the bot can access raw audio and video data. The guide names three uses for that data: recording, transcription and AI processing. If you want invisible, read-only access instead, the guide directs you to a bot built on RTMS, its alternative approach.